`process_query` in the Ruby Model Context Protocol (MCP) client tutorial runs a tool loop around calls to Claude. In each turn it executes every tool that Claude asked for, returns all of the results in one message, and calls Claude again with the tools still attached. The loop is written as `MAX_TOOL_TURNS.times do`, with `MAX_TOOL_TURNS = 10`. It ends when Claude replies without a tool call or when those 10 turns are used up.